**I have the Admin role in our Claude organization, so I should be able to administer Claude Tag in Slack, right? I can't seem to edit access bundles.**

No, the names are similar but they are separate things. The built-in **Admin** role doesn't include the **Claude Tag Admin** permission. With the Admin role, you can take the actions open to any channel member, in Slack channels you belong to. Examples are writing channel memory and creating, listing, or disabling a scheduled job.

Editing a bundle isn't among a channel member's actions. On the Enterprise plan, an Owner can delegate many Claude Tag controls through the **Claude Tag Admin** permission, so ask an Owner if you need wider access.